**Design note: keeping bulky tool output out of Claude's context**

*Problem.* An agent built on the Claude API has to find engineers who overspent on Q3 travel, using a third-party-style expense API. Its `get_expenses` function can return several hundred line items per employee, each with metadata such as receipt URLs, approval chains and merchant details.

*Approach.* Programmatic Tool Calling (PTC) has Claude write code that calls tools within the code execution environment and filters the results before they reach the model's context window. The Claude Cookbook demonstrated this on November 24, 2025, with `claude-sonnet-4-6` and a mock expense API.

*What reached the model.* Claude's script retrieved Q3 expenses for all eight engineering team members and totaled the travel spending in code. The raw records stayed in the execution environment. The model received a few printed lines naming the three people above the $5,000 standard budget: Alice Chen, Carol White and Grace Taylor.

*Cost observed.* The response that came after those eight `get_expenses` calls used 5,430 tokens in all, made up of 4,751 input tokens and 679 output tokens.

*Staging.* A PTC task can span more than one script. Claude can run code, read what it printed, and write further code based on that output. In this run the first script narrowed eight employees down to three. Claude then wrote a second script that called `get_custom_budget`, the tool that reports custom travel budget exceptions, for `ENG001`, `ENG003` and `ENG007` only.